Copied from staging, the config for a concert-venue seating assistant's key-publishing service still lists the staging hostname, while production tokens name a different address as their issuer.

The service is the SPIRE OIDC Discovery Provider. Under Workload Identity Federation for the Claude API in `discovery` mode, Anthropic validates JWT-SVIDs (SPIRE's signed workload tokens) by fetching the discovery document and JSON Web Key Set (JWKS) that it publishes. The provider's `domains` list determines the host serving them, and it must contain the hostname in SPIRE Server's `jwt_issuer`.

In `server.conf`, inside the `server` block:

```text
jwt_issuer = "https://oidc-discovery.prod.example.com"
```

In `oidc-discovery-provider.conf`:

```text
domains = ["oidc-discovery.prod.example.com"]
```

The `domains` entry is the bare hostname, and `jwt_issuer` is the full URL. That URL is the one registered with Anthropic.